# LlamaIndex and the Claude Cookbooks

LlamaIndex is a data framework for LLM-based applications that benefit from context augmentation. Its code is hosted on GitHub in the repository `run-llama/llama_index`, and its documentation is at https://docs.llamaindex.ai/en/stable/.

The Claude Cookbooks, kept in the GitHub repository `anthropics/claude-cookbooks`, offer code and guides that help developers build with Claude. One folder in that repository, `third_party/LlamaIndex`, is devoted to this framework. It carries the title "LlamaIndex <> Claude Cookbooks" and provides six cookbooks for building LLM applications using Anthropic and LlamaIndex. Their topics, in the order listed, are:

1. Basic RAG
2. Router query engine
3. Sub-question query engine
4. ReAct agent
5. Multi-document agents
6. Multi-modal

The first entry in the list is `Basic_RAG_With_LlamaIndex.ipynb`. RAG stands for retrieval-augmented generation, and this notebook helps developers build RAG pipelines with LlamaIndex. The last entry is `Multi_Modal.ipynb`, which helps developers build multi-modal applications using LlamaIndex. The four notebooks between them deal with query engines and agents.

Two general points about the Claude Cookbooks apply to a reader who starts here. A Claude API key is needed to make the most of the examples. The code examples across the repository are written primarily in Python, although the concepts can be adapted to any programming language that supports interaction with the Claude API.